**Why "still working" text doesn't keep a tool call open**

Suppose an application answers a slow tool call on the Claude Messages API with this block and plans to send the real output later:

```json
{ "type": "tool_result", "tool_use_id": "toolu_01", "content": "Still working." }
```

That call is already over. A first result that lacks `status` counts as final, so a later result for `toolu_01` isn't accepted, and the wording of `content` changes nothing. To leave room for later output, the first block needs `"status": "running"`. Neither `completed` nor `failed` has that effect, because only `running` turns the call into an async tool call.